**Adding Claude's two Microsoft 365 apps to an Entra tenant by hand**

To set up the Microsoft 365 connector for Claude manually, an administrator first gives both of its apps an identity in the tenant. The app ID `07c030f6-5743-41b7-ba00-0a6e85f37c17` belongs to M365 MCP Server for Claude, and `08ad6f98-a4f8-4635-bb8d-f1a3044760f0` belongs to M365 MCP Client for Claude. Each ID goes in the `appId` field of its own request in Microsoft Graph Explorer. The server's request looks like this:

```
POST https://graph.microsoft.com/v1.0/servicePrincipals
{"appId":"07c030f6-5743-41b7-ba00-0a6e85f37c17"}
```

Repeating it with the client's ID creates the second service principal.